# Work plan: one cluster and one host lose their connect token

An organization runs a Claude Enterprise MCP tunnel in two places: a Kubernetes cluster installed with Helm, where the team stores the token itself, and a Docker Compose host. Both used a connect token that leaked and has now been revoked, so both are disconnected.

| Target | Where the new token goes |
|---|---|
| Helm cluster | A new Secret, under the key `connect-token` |
| Docker Compose host | The file `data/connect-token` |

**Owner.** Create a token for each target under **Connect tokens** on the tunnel's page, which makes two here. Send them to the engineer through the secrets manager.

**Engineer, on the cluster.** Create the Secret (for an install with another name, replace `mcp-tunnel`):

```bash
(
  printf 'Connect token: '; read -rs TOKEN; echo
  [ -n "$TOKEN" ] && printf %s "$TOKEN" |
    kubectl -n mcp-tunnel create secret generic "tunnel-connect-$(date +%Y%m%d%H%M)" \
      --from-file=connect-token=/dev/stdin
)
```

`kubectl` prints the timestamped `tunnel-connect-` name. That name becomes the value of `tunnel.connectTokenSecret`, the Helm setting that identifies the Secret holding the token. From then on, the old name is off limits, whether set by hand or restored by a rollback, because that Secret holds the leaked token.

**Engineer, on the host.** In the deployment directory, store the second token:

```bash
(
  sudo -v && printf 'Connect token: ' && read -rs TOKEN; echo
  [ -n "$TOKEN" ] && printf %s "$TOKEN" |
    sudo install -m 0400 -o 65532 -g 65532 /dev/stdin data/connect-token &&
    sudo ls -l data/connect-token
)
```

The prompt hides the input, and an empty entry writes nothing. Expect a listing with the current time and a nonzero size.

Each target still needs its pods or `tunnel-client` service restarted and checked afterward.